While reviewing a pull request, Tomás notices that the author of a Claude Code mod has described the same new capability in two different files inside the mod. He also wonders how this fits with an engine that already offers that capability.

A mod is a Claude Code plugin built on a hooks module, and it may add a noun, a member of `$` such as `$.telemetry`, in the `engine.create` fold. The noun's types belong in the mod's `types/index.d.ts`, known as the noun contract, and that contract is the mod's only declaration of the noun. Tomás therefore asks for the second description to be removed.

His other question has a separate answer. An engine that has the noun too declares its own version in `claude-code.d.ts`, while the mod's declaration remains in its contract.